Dispatchers at a taxi cooperative report that "the Claude thing broke around noon", and the developer has only a status number saved for each failure. They want to know which fields are dependable enough to store.

The Claude API returns every error as JSON. The top-level `error` object always holds a `type` and a `message`, and a `request_id` field identifies the call for tracking and debugging:

```json
{
  "type": "error",
  "error": {
    "type": "not_found_error",
    "message": "The requested resource could not be found."
  },
  "request_id": "req_011CSHoEeqs5C35K2UUqR7Fy"
}
```

Saving those three values per failure gives each report something to trace. The `type` column should accept any string, because the API versioning policy lets the values in these objects expand and lets new `type` values appear.